# Worked example: reading a service account's workspace entry

An administrator wants to know what role a service account holds in each of its workspaces. The beta Claude API endpoint List Workspaces For Service Account provides the answer. With `$SERVICE_ACCOUNT_ID` set to the account's ID, the administrator runs:

```bash
curl https://api.anthropic.com/v1/organizations/service_accounts/$SERVICE_ACCOUNT_ID/workspaces \
    -H 'anthropic-version: 2026-10-21' \
    -H "Authorization: Bearer $ANTHROPIC_API_KEY"
```

The bearer value has to be an OAuth access token with the `org:admin` scope, since the endpoint does not accept Admin API keys. A 200 response looks like this, with placeholder strings standing in for the IDs and the cursor:

```json
{
  "data": [
    {
      "created_by_actor_id": "created_by_actor_id",
      "implicit": true,
      "service_account_id": "service_account_id",
      "type": "service_account_workspace_member",
      "workspace_id": "workspace_id",
      "workspace_role": "workspace_admin"
    }
  ],
  "next_page": "next_page"
}
```

**The outer object.** `data` is an array whose items are `BetaServiceAccountWorkspaceMember` objects, and `next_page` is either a string or null.

**The role.** The administrator pairs `workspace_id` with `workspace_role`. In this entry the role is `workspace_admin`. Because each entry includes its own `workspace_role`, the role can be read workspace by workspace from the list itself.

**The `implicit` flag.** A value of `true` marks the implicit default-workspace membership. The endpoint returns this entry when the service account lacks an explicit membership in the default workspace, and places it at the head of the first page.

**The remaining fields.** `type` labels the object as `"service_account_workspace_member"`, and the entry also holds `service_account_id` and `created_by_actor_id`.